**Q: New to this. Our support tool vendor sent a link to apply for Anthropic's safeguards program. What do I click?**

The link opens the Verification Portal, Anthropic's site for applying to programs such as Enterprise Frontier Safeguards (EFS, in beta). The steps run in this order:

1. Open the link and sign in to your company's organization. If your company has none, create one and select **Company or organization**.
2. Click **Link profile**, which links the organization to your user profile at the vendor.
3. From the programs offered, open **Enterprise Frontier Safeguards** and start the application.
4. Follow the prompts. If the form asks how you're applying, select **From a platform's link**.

The portal calls your vendor a platform or partner, which explains that last label. An individual account can't apply.